Files in a credential directory that Claude Code normally hides from sandboxed commands can turn readable after a configuration change meant to protect just one of them. This happens on Linux and WSL2, where masking a single file inside a default-hidden directory may expose the directory's other contents. Masking means that sandboxed commands read a placeholder copy of the file. The change to look for is an entry with `"mode": "mask"` in the `sandbox.credentials.files` setting.